`chatSessionRetentionDays`, `coworkSessionRetentionDays` and Free up space changed how they judge activity in Claude Desktop v6.28899.2 (2026-11-19), for third-party (3P) deployments. An idle chat or Cowork task no longer lasted one more period each time a person turned a connector or tool on or off. Renaming it, pinning it or moving it to a project no longer counted as activity either. Sending a message did count.